A sales director refuses to use an AI tool for her quarterly numbers because she fears it will make figures up. L'Oréal faced the same risk, known as hallucination, in its conversational analytics system, which answers employees' natural language questions about data. Its response lies in the multi-agent architecture. Specific types of queries are routed to purpose-built agents, such as a dedicated calculator agent for calculations, while Claude manages the overall workflow and synthesizes the results. The Claude Platform case study on L'Oréal says this design helps mitigate potential accuracy issues and maintains high accuracy across diverse analytical tasks. Thomas Menard, Head of Agentic Platform and LAB at L'Oréal, put it this way: "Risk of hallucination has been tracked by the team and mitigated." His word is mitigated, not eliminated.